Tests of the healthcare contracts engine must never touch the live database, according to the contracts `verify` skill in anthropics/healthcare. A throwaway run therefore needs a scratch location. The path supplied should be the parent directory, not a folder already ending in `documents`, because the documents server (the MCP server behind the contracts skill) adds `documents/` on its own. That scratch parent directory is set through the environment variable `CLAUDE_HEALTHCARE_DATA`.